URL constraints on `issuer_url`, `jwks.discovery_base` and `jwks.url` in Claude Platform's Workload Identity Federation require the `https` scheme, port `443`, and a public DNS hostname resolving to public IP addresses, with no IP literals. They bind only URLs that Anthropic connects to. In the `explicit_url` and `inline` JSON Web Key Set (JWKS) modes, and in `discovery` mode with `jwks.discovery_base` set, Anthropic never fetches `issuer_url`. It just compares the value to the JWT `iss` claim as a string, so an internal hostname or non-standard port is allowed there.